`auto` and `none` are the two `tool_choice` types that Claude Opus 5.6 (`claude-opus-5-6`) accepts in the Messages API, and `auto` applies by default. Any other type can return a 400 error, so a tool call can't be forced on this model. A developer who needs the model to use a tool asks for the call in the prompt. The field's spelling varies by SDK: `toolChoice` in Java and PHP, and `ToolChoice` in C# and Go.